Every tool listed for the vidIQ connector in the Claude marketplace has a name that begins with the prefix `vidiq_`. Among them are these five:

```
vidiq_keyword_research
vidiq_youtube_search
vidiq_outliers
vidiq_trending_videos
vidiq_trend_categories
```

The vidIQ listing describes the connector as giving Claude creator intelligence and content workflows across YouTube, Instagram and TikTok, including research on YouTube keywords, trends and outlier videos.